**Design note: the states behind a "change direction" button for Claude Managed Agents**

Our interface lets a user halt an agent and give it a new instruction. It is built on Claude Managed Agents (beta, header `managed-agents-2026-04-01`) with the Python SDK.

*Request.* One call carries both events, with the interrupt first:

```python
client.beta.sessions.events.send(
    session.id,
    events=[
        {"type": "user.interrupt"},
        {
            "type": "user.message",
            "content": [{"type": "text", "text": "Instead, update the install guide."}],
        },
    ],
)
```

*State 1, "Stopping".* The call comes back once the events are queued, which tells us nothing about whether the agent has stopped. Until the agent applies the interrupt, the session is still `running` and the interrupt's `processed_at` timestamp is `null` (`None` in Python). A model response in progress ends immediately, but running tool calls can delay the interrupt, so this state has no fixed length.

*State 2, "Stopped".* The `user.interrupt` event shows up on the stream, and a `session.status_idle` event closes the interrupted turn. Its `stop_reason.type` is `end_turn`, exactly what a naturally finished turn reports. The interface therefore cannot use the stop reason to tell a halt from a completion.

*State 3, "Redirected".* The agent begins a new turn from the `user.message` that followed the interrupt.

*Exception for workflow runs.* An interrupt ends none of the workflow runs that are open. One that is running can hold the session in `running`, and the idle event might not come. The interface must not depend on that event to leave the "Stopping" state.

*Exception for async tools.* In a session with async tools, the agent writes scripts and calls its tools from them. The interrupt ends the unfinished scripts on each thread it reaches and closes their calls.